A logistics firm's developer has a thread that checks a server every few seconds for shipment updates. He wants each update pushed to the people in a Zoom Video SDK session on Linux, but SDK calls from that thread fail with error code 2.

Linux SDK calls belong on the GLib main thread, and `g_idle_add()` queues work onto the GLib main loop from any thread. The Zoom plugin's example in Anthropic's knowledge-work-plugins repository does this in `SendToAllFromBackground()`. It heap-allocates a `SendCmdContext` struct holding the SDK pointer and the command string, then hands it to `g_idle_add` with a function that performs the send on the main thread:

```cpp
struct SendCmdContext {
    IZoomVideoSDK* sdk;
    std::string cmd;
};

void CommandHandler::SendToAllFromBackground(const std::string& command) {
    auto* ctx = new SendCmdContext{m_sdk, command};
    g_idle_add(sendCommandOnMainThread, ctx);
}
```

His polling thread calls this method.